**Sampling values are ignored by C# chat adapters after the v13 upgrade**

An application that tuned sampling while calling Claude through the `IChatClient` interface can no longer rely on those settings once it upgrades the Anthropic C# SDK to v13, the release for API version `2026-10-21`. The adapters disregard the temperature, top-k, and top-p values they are given. This affects adapters obtained from `AsIChatClient()`, and the ignored properties are `ChatOptions.TopP`, `ChatOptions.TopK`, and `ChatOptions.Temperature`.